Every internal tool at Gustavo's engineering firm comes from a staffed platform team, and leadership wants Claude workflows to follow the same path instead of circulating between desks. In Claude Enterprise, the "Centralized" posture fits. A posture is the organization's rule for who may create, share, and scale customizations such as skills (packaged workflows Claude loads when needed) and plugins. It is the choice when a staffed central team already owns how internally built tools get made and scaled. That team builds and vets everything, and members install from what is published to the organization. The settings are Skill sharing off, Publishing set to "Off", and Owner provisioning only, where an Owner uploads a skill to every member's list. Everything in use meets the firm's standards, and the trade Gustavo accepts is slower spread.